**The secret store footer in MCP Inspector dialogs**

The footer at the bottom of **Server Settings**, **Client Settings** and the **Add / Edit / Clone server** dialogs in the MCP Inspector web client names the secret store in use, so it is visible where a secret gets typed. It becomes a warning in four cases: secrets are memory-only and lost on restart, they are in an unencrypted file, the file has loose permissions, or the file can't be read.